**Why a Managed Agents tool confirmation returns a 400**

A 400 in response to approving or rejecting a tool call in Claude Managed Agents can mean the call was never waiting for a decision. One case is an attempt to allow a call that the server refused under the `auto` policy, which has the server evaluate every call. Such a refusal is final from the client's side. Before sending `user.tool_confirmation`, check the triggering event, such as `agent.tool_use`: the confirmation fails with a 400 unless that event's `evaluated_permission` is `"ask"`.